After a short run of desktop actions, such as a click followed by typing, Claude needs to see the outcome before choosing what comes next. With the computer use toolset (`computer_toolset_20260801`), supported models such as Claude Opus 5.6 can return several actions in one response, called a batch action, and they typically close that sequence with a call that captures the screen. That closing call is the `screenshot` member tool. The pattern is typical, not guaranteed, so some batches end on a different action.